# Worked example: reading Claude Science setting changes in the Compliance API

An administrator calls `GET /v1/compliance/activities` in the Compliance API and finds a `ClaudeOrganizationSettingsUpdated` activity, the record of a change to organization settings. Its `updates` array contains one entry per changed setting, and in this case all four concern Claude Science:

```json
[
  {"type": "claude_science_local_execution_enabled", "previous_value": false, "current_value": true},
  {"type": "claude_science_cloud_execution_disabled", "previous_value": null, "current_value": true},
  {"type": "claude_science_auto_review_enabled", "previous_value": true, "current_value": false},
  {"type": "claude_science_saved_work_import_enabled", "previous_value": false, "current_value": true}
]
```

**Entry 1.** This setting lets members have Claude Science run code on their own computer, inside the virtual machine of the Claude desktop app. It moved from off to on.

**Entry 2.** The name ends in `_disabled` because the setting is a restriction: it keeps Claude Science from running code in Anthropic-hosted cloud environments. The null `previous_value` means that the organization had not set it, so Claude Science was not restricted by it. After the change the restriction is on.

**Entry 3.** The setting that lets members turn on Claude Science auto-review was switched off.

**Entry 4.** The setting that lets members take Claude Science app work saved on their computer and add it to Claude was switched on.

Entries 1 and 2 both show `true`, yet they point in opposite directions: the first permits execution on members' computers, and the second blocks execution in Anthropic-hosted cloud environments.

For these four types, `current_value` and `previous_value` are optional and can each be a boolean or null, so a parser has to accept entries in which either field is missing.